**Post-incident review: product descriptions published under the wrong items**

*What happened.* A catalog job sent one Messages request per product through the Message Batches API on the Claude API, using `claude-opus-5-6`. After import, several products displayed text that had been written for other products.

*Cause.* The importer read the results from top to bottom and gave the first result to the first product, the second to the second, and so on. The Message Batches API makes no promise that output follows input order. Results can come back in any sequence, and a later request's result can precede an earlier one.

*What the file offered all along.* Batch results are in `.jsonl` format: each line is one valid JSON object and describes one request. Every line starts from the same outline:

```jsonl
{"custom_id":"my-first-request","result":{"type":"succeeded","message":{...}}}
```

The `custom_id` is the unique identifier that the job chose when it built the request. Inside a succeeded result, `message` has fields such as `id`, `role`, `model`, `content`, `stop_reason`, `stop_sequence` and `usage`, the last with `input_tokens` and `output_tokens`.

*Fix.* The job now sets each `custom_id` to the product's catalog key and looks products up by that value. Results can be large, so the Python importer also stopped downloading everything at once and streams instead, reading memory-efficient chunks and handling a single result per iteration:

```python
import anthropic

client = anthropic.Anthropic()

for result in client.messages.batches.results(
    "msgbatch_01HkcTjaV5uDC8jWR4ZsDV8d",
):
    match result.result.type:
        case "succeeded":
            print(f"Publish text for {result.custom_id}")
        case "errored":
            print(f"Failed: {result.custom_id}")
        case "expired":
            print(f"Expired: {result.custom_id}")
```